**Q: I'm validating Claude role permissions and my checker rejected `interactive` on a connector row. I thought connector permissions could only be `use` or `always_allow`.**

That restriction holds for `connector_tool` grants, but not for the broader connector resources. In the Claude API's List RBAC Role Permissions response (`GET /v1/organizations/rbac_roles/{rbac_role_id}/permissions`, Claude Enterprise organizations only), a grant whose `resource.type` is `connector` or `all_connectors` can carry any of three kinds of `action`:

- a tool-access action: `use` or `always_allow`
- the scope action: `grant`
- an authentication-method action: `interactive` or `managed`

Your checker should therefore accept five values on those two resource types. A `connector` resource identifies its connector with `connector_id`, while `all_connectors` has no identifier field.